An upload to a Claude connector's tool takes two calls. In Anthropic's Python sample (`mcp` 2.3.0), the first answers with `"resultType": "input_required"`, a `requestState`, and an `uploads` list in `_meta` under the experimental `io.modelcontextprotocol/files` extension. Each target in the list holds `fileId` (the file's `id`), `url`, `headers` with the file's `mimeType` as `Content-Type`, and `"credentials": "omit"`. File `data` sent inside the first call gets a `complete` result with `isError: True`. The server separates the two calls by checking `request_state`:

```python
if params.request_state is None:
    return await first_call(params, ctx)
return await second_call(params, declared, ctx, params.request_state)
```